Marta maintains a Claude Code plugin for her support team. Its command folder has grown crowded, and she wants the admin tools and half-finished experiments kept apart from the everyday commands.

The `commands` field in the plugin's manifest, `.claude-plugin/plugin.json`, names additional directories or files containing command definitions. It takes either one string, such as `"./custom-commands"`, or an array of strings, and its default is `["./commands"]`.

```json
{
  "commands": [
    "./commands",
    "./admin-commands",
    "./experimental-commands"
  ]
}
```

Her existing commands keep loading, because custom paths supplement the default `commands/` directory and do not replace it. The plugin-dev manifest reference gives three uses for the field: organizing commands by category, separating stable commands from experimental ones, and loading commands from shared locations.